A developer writing a README for an open-source Claude chat template wants to describe accurately each option the template enables. One option lets Claude take longer over hard questions and answer easy ones fast. He needs one line on its data handling status and on which endpoint that status covers.

The option is adaptive thinking, where Claude determines per request whether to reason and how much. It is HIPAA eligible. It is also eligible for zero data retention, with restrictions that apply to Covered Models. For both kinds of eligibility, the applicable endpoint is `/v1/messages`, the Messages API.

His README can therefore state HIPAA and zero data retention eligibility for adaptive thinking on `/v1/messages`, keeping the Covered Models restriction beside the retention claim. The template uses the feature by setting `thinking` to `{"type": "adaptive"}` in requests to a supported model.